**Helping users fill in prompt arguments (MCP)**

A person completing a template such as "Plan a vacation" has to enter values for its arguments and may not know which ones are valid. Model Context Protocol (MCP) prompts, the reusable templates supplied by servers, address this with parameter completion, just as MCP resources do. The client asks the server for suggestions and gets back an array of suggested values. The method used for that exchange is `completion/complete`.